**Q: Where should the reasoning for dropping or keeping a Claude tier be documented, if anywhere?**

In the pre-registration, the plan you fix in writing before round 1 of an eval-driven Claude cost-reduction search, alongside items such as the quality floor. The decision in question comes from the cost-plausibility screen, which determines whether each model tier is searched in the model × effort grid or moved to the extension above it. Record both the screen's verdict and its basis. For example, note which tier was moved out, the effort-matched cost projections across the error band, and the token-economy evidence you considered for your workload.